**Former names in the Claude Tag API: the risk when one is accepted**

A former name is a repository or GitHub organization name that has changed on GitHub since you saved it. The Claude Tag API (beta, Claude Enterprise organizations only) normally refuses one in a Bundle repository update, but it can accept it when another repository or organization has taken the name. Acceptance does two things. Access is granted to whatever holds the name now, and the renamed repository or GitHub organization leaves the Bundle if your request omitted it.